Application-side bookkeeping, such as a display order that your code assigns later, need not be part of the JSON that Claude generates through structured outputs. Because the Claude Java SDK includes all `public` fields and getters when deriving a schema from a class, such a member has to be excluded explicitly. Jackson's `@JsonIgnore` does that job. Leave at least one member in place: a class in which every `public` member is ignored and no other member produces a property fails validation.